# Questions about PR Steward starting and stopping

PR Steward addresses review feedback on GitHub pull requests, and attempts to fix failing checks and resolve merge conflicts. These answers cover cases where it doesn't start, or doesn't stop, as expected.

**Why does a pull request have a comment that PR Steward hasn't started?**
One cause is a Claude organization whose default environment is self-hosted while no environment is set for PR Steward. Go to the **Claude Ship** page and, under **Where it runs**, select that self-hosted environment or a different one. Such comments can appear until the selection is made.

**How do I keep it away from one person's pull requests?**
Add the author's GitHub username to **Excluded users** on the **Claude Ship** page. The same page has the wider controls: the **Steward** switch for the whole organization, and **Edit** beside a repository, where you set **Steward** to **Off**.

**I turned it off. Why is it still pushing?**
Turning PR Steward off prevents starts on more pull requests. Pull requests that already have the `claude-pr-steward-watching` label keep getting its work for a time, and for a single excluded author that can be about a week.

**What is the reliable way to stop it on those pull requests?**
Take the `claude-pr-steward-watching` label off the affected pull requests first, and only then turn off PR Steward.

**Can I remove the labels after turning it off?**
Yes, and that stops PR Steward, unless your GitHub organization is linked to more than one Claude organization.